**Personal connectors** is one of the five tabs under **Claude's access** on the Claude Tag admin page at `claude.ai/admin-settings/claude-tag`. A personal connector is a member's own claude.ai connector, which Claude can use for that member's requests in a Slack channel. The tab covers what Claude holds for review when it uses those connectors. Claude Tag runs on Team and Enterprise plans, and requiring review of personal connector results is available on the Enterprise plan.